A board member at a mid-sized firm hears that building an AI product takes a large, dedicated team, and he asks what persuaded other companies to commit. At Pendo, a product analytics company, the persuading evidence came from a two-person effort. Zain Lakhani, Pendo's Chief AI Officer, said that he and Pendo's CEO shipped production software with the Agent SDK when they started Novus, Pendo's product for detecting and fixing usability issues in customer applications. "That's what convinced us this was real," he said in Anthropic's customer Q&A with Pendo. Lakhani's reasoning rested on who the two builders were, since one of them was also running the company. If two such people can build and launch a product, he concluded, "the barrier to entry is much lower than people think."